When members of a Claude Team or Enterprise organization can't make designs, can't move work from the standalone Claude Design site, and never see the "Claude Design lives here now" banner, artifacts may be turned off, since Claude Design in Claude relies on them. By default Artifacts, Organization-wide sharing, and Design and Slides start enabled. Design systems differs by plan, starting off for Enterprise and on for Team. An owner reviews all of these in Organization settings > Artifacts, where Design and Slides and Design systems appear under Templates.